# Metadata first, instructions second

An Agent Skill needs to state structured facts about itself and also give an agent written directions. The Agent Skills format puts both in a single file. Structured fields are written in YAML as frontmatter, meaning a header block at the very start of the file, and the directions are written in Markdown beneath that header. A file holding only Markdown instructions, with no YAML header above them, does not meet the format. The file that must follow this YAML-then-Markdown order is `SKILL.md`.